Sorbet users looking for `T::Enum` instances in the Anthropic Ruby SDK won't find any, because the library has no `sorbet-runtime` dependency and so can't supply them. An enum constant is instead a primitive when the program runs: `Anthropic::MessageCreateParams::ServiceTier::AUTO` is the symbol `:auto`. Asking Sorbet for its type shows `T.all(Anthropic::MessageCreateParams::ServiceTier, Symbol)`. Values of this kind are called "tagged symbols."

```ruby
T.reveal_type(Anthropic::MessageCreateParams::ServiceTier::AUTO)
```